The system prompt does not count as a URL source for the Claude API's web fetch tool. Neither does Claude's own output, nor the results of other server-side tools such as code execution, the MCP connector or tool search. A URL seen only in those places cannot be fetched. When you want a link from the system prompt to be retrievable, repeat it in a user message as well.